**Briefing: getting to know an unfamiliar project with RPG Maker Helper by oasis-b**

*What it is.* The Claude marketplace lists RPG Maker Helper, a plugin from oasis-b. It has Claude explain an RPG Maker MV or MZ project and find the bugs in it, looking at events, switches, items, maps and plugins. Claude phrases what it finds in the editor's own words.

*Limit to note.* RPG Maker Helper is read only.

*Seeing the layout.* Someone who takes over another person's game may want to learn how its areas fit together. The `/world-map` command addresses this by producing a diagram of every RPG Maker map, with the connections between the maps drawn in.

*Reviewing the game's plugins.* Plugins are one of the five areas that RPG Maker Helper covers, and `/plugin-audit` is the command devoted to them. It does three things. It checks the order of the RPG Maker plugins, it checks for conflicts among them, and it gives a summary of what each plugin does.

*How the two commands differ.* `/world-map` deals with maps and delivers a diagram, while `/plugin-audit` deals with plugins and delivers checks and summaries. Each command works on a set: `/world-map` covers every map, and `/plugin-audit` sums up each plugin. A newcomer could run the two in either order to learn how the maps link up and what the plugins do.